To take a user out of a workspace from the command line, set `WORKSPACE_ID` to the workspace's ID, `USER_ID` to the user's ID and `ANTHROPIC_API_KEY` to the API key, then run this against `api.anthropic.com`:

```bash
curl https://api.anthropic.com/v1/organizations/workspaces/$WORKSPACE_ID/members/$USER_ID -X DELETE -H 'anthropic-version: 2026-10-21' -H "Authorization: Bearer $ANTHROPIC_API_KEY"
```

The `anthropic-version` header shown here is optional. This command invokes the Claude API's beta Delete Workspace Member endpoint.